**Is Anthropic's example command validator the official policy I'm supposed to ship unchanged with the bash tool?**

No, the policy is yours. With the Claude API's bash tool, each application decides which commands and shell operators it allows. The Python example permits nine commands and refuses these operators when they are written as separate words:

```python
ALLOWED_COMMANDS = {"ls", "cat", "echo", "pwd", "grep", "find", "wc", "head", "tail"}
SHELL_OPERATORS = {"&&", "||", "|", ";", "&", ">", "<", ">>"}
```

Left as is, it turns away spaced `&&` chaining, pipes and redirection, which Anthropic's other bash tool examples use. Both `cd /tmp && pwd` and a script created with `cat > fetch_joke.py` would be refused. Adjust the sets to your workload, and remember that the check only catches obvious mistakes. Enforcement comes from running the session in a container or virtual machine.